Your app's users may chat with a support bot and have no idea that Claude writes the replies. Their messages still reach the Claude API as requests under your organization, alongside your company's own usage, because the attribution follows the organization that makes the call. In the terms used for Claude API user profiles, these customers are your end customers, and the label applies even when the name Claude is never shown to them.